`session.status_idle`, `session.error` and `agent.message` are examples of what a Claude Managed Agents session (beta) sends back to an application. The first two are session events and the third is an agent event. Span events are the remaining kind. Between them, these three kinds report the session's state and the agent's progress. Their type strings, like those of the events an application sends, follow the form `{domain}.{action}`.